A product team may want users to see what an agent is doing at each step, but not how it reasons. On the Claude Messages API with a supported model such as Claude Opus 5.6, that calls for filling in only the notes written between tool calls, known as progress updates, and leaving the reasoning blocks empty. The setting that does so is `thinking.display: "updates"`, sent with the `thinking-display-updates-2026-08-18` beta. If the team decides that reasoning belongs on screen too, a summary of the thinking is the better fit.